A product manager at a startup imagines a searchable directory of every Model Context Protocol (MCP) server, with categories and listings. She heard that the MCP Server Card Working Group deals with discovery and assumes it will build that directory.

It will not. A general-purpose MCP server registry or catalog is explicitly out of scope for the Server Card Working Group, because the Registry Working Group (Registry WG) owns that area. The Server Card group works on a narrower problem: what an MCP Server Card is, its standardized document format, and how a client discovers the card for a given server. Her directory idea belongs with the Registry WG. The two groups are related, and the Server Card group coordinates with the Registry WG on format.